While reviewing a colleague's pull request, Dmitri, a site reliability engineer at a travel booking site, sees a line in a key-editing script that sends a date as an HTTP header. He asks whether the line is mandatory and what value it should hold.

That line is the `anthropic-version` header. For Update API Key, the beta Claude API endpoint `POST /v1/organizations/api_keys/{api_key_id}` that edits an organization's API key, `anthropic-version` is an optional string header. The reference curl example for the endpoint sends it with the value `2026-10-21`:

```bash
-H 'anthropic-version: 2026-10-21'
```

So the answer to Dmitri's first question is that the header is optional for this endpoint. If the team keeps it, `2026-10-21` is the value that matches the reference example.